An e-learning vendor installs its course tutor in each customer's own cloud account: some use AWS, others Google Cloud or Microsoft. The next release should show the lesson passage behind every answer, and the developer is filling in a per-platform availability chart.

Citations, the Claude feature that returns the exact passages supporting each claim, is stable on all of these platforms:

- Claude API
- Amazon Bedrock
- Amazon Bedrock (bedrock-runtime)
- Claude Platform on AWS
- Claude Models on Google Cloud (Anthropic managed)
- Claude Models on Google Cloud (Google managed)
- Microsoft Foundry

The feature is also eligible for zero data retention (ZDR), with restrictions that apply to Covered Models. The tutor turns citations on by setting `citations.enabled=true` on each lesson document in a request.